An organization that runs Jira or Confluence on its own Atlassian Data Center instance needs a different Claude Tag setup from Atlassian Cloud customers. Its personal access token travels in a Bearer header, which the **Jira & Confluence** entry doesn't cover. If the environment is Anthropic-hosted, public internet access to the instance is a requirement. The setup that fits is a custom connector whose credential type is **Bearer** and whose **Allowed websites** field holds the instance's hostname.